**Are the sample receipts in the Gate expense approver cookbook picked on purpose to exercise the whole policy? I assume they aren't random.**

Yes, they are chosen deliberately. The twelve receipts in the Gate expense-approver example of Anthropic's Claude Managed Agents cookbooks are designed to hit every branch of the sample policy. A handful should auto-approve cleanly. One has no receipt image where the policy demands one. A couple fall in the manager-approval band, and two are over the threshold. One is a travel charge, which always escalates regardless of amount, and one has a deliberately ambiguous category. The receipts are stored in `inbox/receipts.jsonl`, and the policy they are checked against is `policy.yaml`.